**Q: A reviewer flagged my script because it copies externally supplied text into a JSON body for `ant`. The JSON is properly encoded, so where's the danger?**

Valid JSON doesn't cover this case. In a stdin body, the `ant` CLI for the Claude API reads a string that starts with `@` as an `@file` reference and replaces it with the contents of the named local file. Someone who controls the text can therefore name a file on your machine and have `ant` send it. Escape any leading `@` in such strings, which in JSON is written `\\@`:

```sh
ant beta:agents create <<'JSON'
{"name": "Helper", "model": "claude-opus-5-6", "system": "\\@team asked for short answers."}
JSON
```

Apply the escape to every string in the body that can hold text you don't control.